**Rate limits and ramp limit for Claude Sonnet 5.6**

On the Claude API, the rate limits of Claude Sonnet 5.6 are shared with Claude Sonnet 5.5, and that sharing includes any custom limits. The ramp limit, which concerns how quickly traffic grows, is different: Claude Sonnet 5.6 has its own. For this reason, an application migrating heavy traffic from Claude Sonnet 5.5 should move it gradually.